**Signed workload tokens and Workload Identity Federation on Claude Platform**

Many hosting platforms can vouch for the code they run. They hand a running job a signed token that states what the job is, and many platforms call it an OIDC token. A service that issues such tokens is an identity provider. GitHub Actions, AWS, Google Cloud, and Kubernetes all act as one.

Workload Identity Federation (WIF) builds on that token. It lets code in a CI pipeline, on a server, or in a cluster call the Claude API with short-lived tokens, so the team has no key to create, copy, or rotate. Under WIF the code acts as a service account, a named identity in the organization that isn't a person, and its access is scoped to one workspace.

Setup belongs to an organization admin, who configures WIF in the Claude Console. The admin works from the guide written for the identity provider in use, such as the guide for GitHub Actions.

The identity provider is a requirement. When a host issues no signed token to the code it runs, WIF isn't available there, and the right credential is a Developer API key. That key works with the APIs that call Claude, among them Messages, Files, and Managed Agents. It comes in types such as personal keys and service account keys. A developer looking for it in the Claude Console finds it on the **API keys** page, where the label is just "API key".

A batch job on Kubernetes can therefore use WIF once an admin has set it up, while the same job on a server with no identity provider sends a Developer API key.